`"error"` for `prefix_mismatch_behavior` belongs in continuous integration (CI). On Claude API models with preserved thinking, for example Claude Haiku 5.5, it fails a request when a thinking block doesn't match the system prompt, tools and messages that preceded it. The CI job replays one multi-turn capture for each traffic class (each kind of traffic the product sends) with this value set. A code change that introduces a new prefix edit, meaning a modification of content already sent, then fails the build.